**Q: What happens if a request inside a Message Batch is marked for a customer to pay? Do we get charged instead?**

You don't, and neither does the customer. Linked billing is the beta Claude Platform OAuth feature that lets your app bill Claude API usage to a customer's own Claude organization, and a Message Batch request can't use it. The Claude API refuses a batch request that's marked for the customer. In the batch results, that request comes back as `errored` with an `invalid_request_error`, and nobody is billed for it.

To get the work done in a batch, send the request again as one that you pay for: set `bill_to` to `self` or omit `billing_policy`.